**Q: My pipeline needs to call Claude Managed Agents from CI. Which auth method should it use?**

Set up Workload Identity Federation. That is the method to use for code that runs in CI or on a server with an identity provider and calls the Claude API, including the Claude Managed Agents beta.

The advice differs for local development, where signing in with Anthropic's `ant` command-line tool is recommended:

```bash
ant auth login
```

That command opens a browser for the sign-in. A typical project therefore uses both: the CLI sign-in on each developer's machine, and Workload Identity Federation in the pipeline. A Claude API key, set in the `ANTHROPIC_API_KEY` environment variable, is another supported way to authenticate.